Mei's Python script for the bar at the bottom of Claude Code crashes on a missing key when a session begins, because it indexes straight into the usage data. Her teammate Jonas hits a similar error in his Node.js version.

Both are Claude Code status line scripts, which read JSON session data on stdin. The `rate_limits` object is present only for claude.ai Pro, Max, and Ultra subscribers, or behind a Claude apps gateway with spend limits, and only after the first API response, so each lookup needs a guard. Python chains `.get()` calls with empty defaults and then tests `is not None`:

```python
parts = []
rate = data.get('rate_limits', {})
five_h = rate.get('five_hour', {}).get('used_percentage')
if five_h is not None:
    parts.append(f"5h: {five_h:.0f}%")
```

Node.js uses optional chaining followed by `!= null`:

```javascript
const parts = [];
const fiveH = data.rate_limits?.five_hour?.used_percentage;
if (fiveH != null) parts.push(`5h: ${Math.round(fiveH)}%`);
```